**Code review: a per-user update window on the Claude API List chats endpoint**

The change under review polls the compliance endpoint `GET /v1/compliance/apps/chats` for chats by given users that were updated within a time window:

```
GET /v1/compliance/apps/chats?user_ids[]=<user_a>&user_ids[]=<user_b>&updated_at.gte=2026-03-01T00:00:00Z&updated_at.lt=2026-03-02T00:00:00Z
```

**Blocking: deprecated combination.** This request pairs `user_ids[]` with `updated_at.*` filters. That pairing is deprecated whichever update-time filter is used, and after 2026-09-22 such requests are rejected with HTTP 400. Adding `order_by=updated_at` would not rescue it, since that sort key together with `user_ids[]` is rejected as well.

**Requested fix.** Drop `user_ids[]`, sort by update time, and page with the `after_id` cursor, whose value is the `last_id` of the latest response:

```
GET /v1/compliance/apps/chats?order_by=updated_at&updated_at.gte=2026-03-01T00:00:00Z&updated_at.lt=2026-03-02T00:00:00Z
GET /v1/compliance/apps/chats?order_by=updated_at&updated_at.gte=2026-03-01T00:00:00Z&updated_at.lt=2026-03-02T00:00:00Z&after_id=<last_id>
```

The rewritten poll returns the same chats, now across the whole organization and in a single request stream.

**Approved: window boundaries.** The timestamps are valid RFC 3339 date-times, which is the format that the time filters take. The `created_at` and `updated_at` query objects each offer four comparisons: `gt` for after a time, `gte` for at or after it, `lt` for before it, and `lte` for at or before it. Using `gte` for the start and `lt` for the end includes the first instant of the window and excludes the last, so two consecutive daily windows don't both match a timestamp at midnight. Keep those operators in the revised request.